**Q: Our intercepting proxy occasionally answers requests with its own page. I'm worried that a self-hosted Claude Code runner will drop whatever it's working on when that hits one of its polls. What does it actually do?**

It keeps working. A runner in a Claude Code self-hosted environment (public beta on Team and Enterprise plans, off by default) allows each poll request 10 seconds. If a request times out, is lost, or returns a response the runner can't parse, like your proxy's page, the runner continues serving its live sessions and retries after a second or two instead of waiting for the next scheduled poll.

Each further failure of those kinds doubles the gap before the next retry, up to 20 seconds. The runner shortens the gap whenever its lease, its claim on a session, is close to expiring.